**The HTTP helper in the MCP weather server**

*How does the Python MCP weather tutorial actually call the weather service, and what happens on a timeout or bad status?*

All requests go through `make_nws_request(url)`. It opens an `httpx2.AsyncClient`, sends a `User-Agent` header and `Accept: application/geo+json`, sets a timeout of 30.0, checks the status with `raise_for_status()` and returns the parsed JSON. Any exception makes it return `None`, so callers must check the result:

```python
USER_AGENT = "weather-app/1.0"

async def make_nws_request(url: str) -> dict[str, Any] | None:
    """Make a request to the NWS API with proper error handling."""
    headers = {"User-Agent": USER_AGENT, "Accept": "application/geo+json"}
    async with httpx2.AsyncClient() as client:
        try:
            response = await client.get(url, headers=headers, timeout=30.0)
            response.raise_for_status()
            return response.json()
        except Exception:
            return None
```

NWS is the National Weather Service. The package name is `httpx2`, and installing `mcp` brings it in because the Python MCP SDK (2.4.0 or higher in this tutorial) depends on it.